Code that serializes unset options as `null` will fail when it creates an environment variable credential in a Claude Managed Agents (beta) vault. The API returns a 400 error ("omit the field instead") if the location object, or either of its booleans `header` and `body`, arrives as an explicit `null`. A developer who wants the default, in which the stored secret is substituted into both request headers and request bodies, should drop the `injection_location` key from the create request completely.